**How to use a Claude limit reset**

A limit reset, the offer that occasionally lets eligible Claude plans restore usage, is redeemed in three steps:

1. Open Settings > Usage (claude.ai/settings/usage) in Claude on the web, Claude Desktop, or Claude Mobile.
2. In the **Limit resets** section, click "Reset for free."
3. Click "Reset for free" again to confirm.

The reset can't be undone once it has been used.